**I pinned only Opus for Claude Code on Bedrock and left Sonnet alone. I expected background work to keep using the built-in Sonnet. Was I wrong?**

You were. In Claude Code on Amazon Bedrock, setting `ANTHROPIC_DEFAULT_OPUS_MODEL` without `ANTHROPIC_DEFAULT_SONNET_MODEL` counts as selecting a primary model, in the same way `--model` does. Background tasks such as session title generation use the selected model, so this line alone takes them off the default Sonnet:

```bash
export ANTHROPIC_DEFAULT_OPUS_MODEL='us.anthropic.claude-opus-4-8'
```

The reasoning is availability: an account that steers its own Opus may not have the built-in Sonnet model enabled. If you'd like Haiku to carry background tasks, set `ANTHROPIC_DEFAULT_HAIKU_MODEL` to a model ID available in your account.